**Q: I can list our plugin marketplaces from a script, so I assumed I could also script creating one and hooking it up to our Git repo. Which endpoint does that?**

None does. Creating a plugin marketplace, connecting it to a repository and deleting it all happen in claude.ai, and the Claude API's beta Plugins API doesn't offer those operations. What your script can do is read the result: `GET /v1/organizations/plugin_marketplaces` lists the organization's marketplaces and its members' personal ones, newest first. So the setup and the repository connection are done in claude.ai, and the script then reads the marketplace's `id`, `source` and `sync_status` from the listing. This applies to Claude Enterprise organizations, the only ones with access to the Plugins API, and excludes those with HIPAA readiness enabled.